Inheriting someone else's setup raises two questions. A developer at a museum ticketing company took over Claude's Slack configuration last week. He wants to know what is in effect in the box-office channel today, and what his predecessor's final edit altered. So far he has been messaging old teammates and guessing.

Claude Tag has a separate lookup for each question. For the present state, read what applies in the channel: the result shows each setting and where it comes from. For the edit, look at the Claude Tag Activity Feed events, which show which settings a change touched.

He reads the channel first to find the origin of an unexpected setting, then checks the events for that setting. The Claude Tag API is in beta, limited to Claude Enterprise organizations, and needs the header `anthropic-beta: experimental-claude-tag-2026-10-21`.